An agent that books rooms through a hotel reservation site keeps stalling. A spinner turns forever, and Claude takes one screenshot after another, each showing the same picture. On another page, the "Confirm" button does nothing when clicked.

Screenshots show the symptom, while the cause sits in the browser's logs. The browser use tool (`browser_toolset_20260801`), Claude's toolset for driving a browser your application runs, offers `read_network` and `read_console` so Claude can diagnose a misbehaving page without repeated screenshots. `read_network` lists the tab's requests and can reveal the failed request behind the spinner. `read_console` lists the tab's console entries and can reveal the script error behind the unresponsive button.

These are optional members, off by default. Enable them in the toolset entry with `"configs": {"read_console": {"enabled": true}, "read_network": {"enabled": true}}`, and only when your browser automation implements them and the task needs them.